A museum's audio-guide team wants its quick script-writing model, Claude Sonnet 5.6, to check its outline with a stronger model partway through. One engineer calls the Messages API, another builds on Claude Managed Agents, and each assumes the other's setup can be copied.

Both want Claude Platform's beta advisor, which lets a faster executor model consult a higher-intelligence advisor model mid-generation. The two APIs enable it in different places. On the Messages API, the request's `tools` list gains a tool of type `advisor_20260301` whose `model` field names the advisor, such as `claude-opus-5-5`, and the request carries the beta header `advisor-tool-2026-03-01`. On Managed Agents, nothing goes into a tool definition. The agent's `multiagent` block gets this setting, with the advisor model filled in:

```
"advisor": {"type": "enabled", "model": ...}
```